A wedding photographer has two years of correspondence in his Zoho Mail account: inquiries, venue details and couples' addresses, all mixed together. He wonders whether an AI assistant could find old threads and tidy the mailbox, or whether it could only read single messages.

According to its listing in the Claude marketplace, the Zoho Mail MCP connector covers more than reading. It can search, read, organize and manage, and it does so for emails, folders, contacts and related mail activities.

His needs fall within that list. Finding a venue's old message is a search, sorting mail by wedding involves organizing emails and folders, and the couples' details are contacts. The connector lets AI assistants work with mailbox data through natural language, so he would state each request in ordinary words.